# Code review: a weekly admin digest built on the Compliance API

The change under review builds a digest of administrative activity from the Compliance API feed with this request:

```http
GET /v1/compliance/activities?activity_types[]=org_invite_link_disabled&activity_types[]=org_ip_restriction_created&activity_types[]=org_users_listed&activity_types[]=org_model_default_updated
```

**Invite links.** The digest reports links that stopped working, yet it watches only `org_invite_link_disabled`. Regenerating the organization invite link invalidates the previous one, so add `org_invite_link_regenerated`. Add `org_invite_link_generated` as well if new links should appear.

**Security controls.** An IP restriction can be edited or removed after creation, which the feed records as `org_ip_restriction_updated` and `org_ip_restriction_deleted`. The security part of the digest also lacks `org_magic_link_second_factor_toggled`, and it lacks `org_purview_sensitivity_label_updated`, which covers both adding and removing a Microsoft Purview sensitivity label on the blocked-label list. Include `org_user_trusted_devices_revoked` too, and describe it fully: an organization admin revoked the member's trusted devices and ended all of the member's active sessions.

**Membership reads.** `org_users_listed` is one of five types for viewing or exporting membership data. A single user being viewed is `org_user_viewed`, invites are covered by `org_invite_viewed` and `org_invites_listed`, and a CSV export of the members list is `org_members_exported`.

**Model settings.** `org_model_default_updated` captures an administrator changing the default model for an organization or a role. Two other administrator switches apply to unified Chat and Cowork, again for an organization or a role: efficient mode is `org_model_low_agentic_mode_updated`, and the model router is `org_model_router_updated`. Each of those two types covers turning the feature on and turning it off, so the digest label should not assume one direction.